**Keep-alive request timeouts**

A keep-alive request refreshes the 5-minute prompt cache on the Claude API, and one that times out can let the cache expire. This happened in one of Anthropic's Claude Sonnet 5.5 triage runs with a 6-minute pause before every turn: 2 of the session's 39 keep-alive requests timed out. The session wrote 214,000 tokens to the cache, against 80,000 to 85,000 in the other two runs, and cost 38% more than the 1-hour cache session of the same run.